**Reply to the analytics team: the "labeled files per member" report**

You asked for a feed from our Inference hooks server (Claude Enterprise, file checks in beta) into the shared application log, to count uploads by Microsoft Purview label and by member. Parts of this need to change.

**Fields we won't send there.** A file frame's `actor`, `file_name`, and `content` can all contain personal data, and we keep them out of general-purpose logs. A per-member breakdown needs `actor`, so it can't be built from that log.

**What a row would mean.** A row is a frame, not a file. The same file can arrive in separate frames, each with its own `request_id` and verdict. A document attached in a chat or a project can produce two frames that nothing links, and a fresh upload of the same file adds another. Please title the column "frames". Our verdicts follow the same logic: each rests only on the frame's contents, so identical files get identical answers.

**How labels are identified.** Each one arrives in this shape:

```json
{
  "type": "mip",
  "label_id": "33333333-3333-3333-3333-333333333333",
  "entra_tenant_id": null
}
```

`label_id` is a lowercase GUID without braces, so normalize your lookup table to that form before joining. `entra_tenant_id` is the GUID of the tenant that the label names, formatted the same way, and is `null` when the label doesn't name exactly one as a GUID. Allow for nulls in that column.

**How far to trust the numbers.** `sensitivity_labels` reports what the file says about itself. A label is plain text within the file, and any person able to edit the file can alter or remove it. The report would show the labels that files carried, not how sensitive the files really were.